**What session creation does in Claude Managed Agents, and what it defers**

Creating a session in Claude Managed Agents does one piece of work immediately and postpones another.

The immediate work is resource resolution. Resources are the things attached to a session for the agent to use: files, GitHub repositories and memory stores. They are listed in the `resources` array, as in this TypeScript SDK call, where `file` is the result of an earlier Files API upload:

```ts
const session = await client.beta.sessions.create({
  agent: agent.id,
  environment_id: envId,
  resources: [
    { type: "file", file_id: file.id, mount_path: "/data.csv" }
  ],
});
```

Each entry is resolved while the create request is handled. A mistyped `file_id`, or a repository that cannot be reached, therefore shows up as a problem with this call and does not wait until the agent is partway through a task. Error handling for bad resources belongs around `client.beta.sessions.create`.

The postponed work is the sandbox, the container in which tools execute. The call above passes no `initial_events`, so the session is registered and nothing more. No work begins, and the sandbox is provisioned later, when the session first has a need for it. A successful response shows that the resources resolved, but it does not show that a container is running.

Each resource kind has its own allowance per session:

- **Files:** 999 at most.
- **GitHub repositories:** more than one is supported, so a single session can hold an application repository and a library repository together.
- **Memory stores** (`type: "memory_store"`): 8 at most. These hold persistent memory that lasts across sessions.